**Allowed Google hosts in Claude Tag**

**Allowed Google hosts** is a field on a Google Cloud identity connected through Claude Tag's federated agent access, which Claude uses in Slack channels under the organization's agent identity. The field accepts three kinds of value: `googleapis.com` itself, a subdomain of `googleapis.com` such as `bigquery.googleapis.com`, or a subdomain of `clients6.google.com`.